**Which claim tells me what customer a Claude Managed Agents grant belongs to, and can I decode the company name out of it?**

Look at `iss`. In a workload authorization grant (beta, available by request), Anthropic sets it to the customer's issuer URL, where the customer is the organization running the agents. Anthropic also sets `tenant`, which repeats the ID at the end of that URL:

```json
{
  "iss": "https://identity.anthropic.com/issuers/iss_abcdefghijklmnopqrstuv",
  "tenant": "iss_abcdefghijklmnopqrstuv"
}
```

The trailing ID is opaque, so there is no company name to extract from it. Identify the customer by matching `iss` exactly against the full issuer URL that you stored with their account during setup.